`localhost`, `127.0.0.1`, and `[::1]` get lighter treatment in the redirect URI rules for a live Sign in with Claude app (beta). Adding a URI on one of these hosts starts no review and needs nothing on a proven domain, that is, a domain verified by a DNS TXT record. Removing or reordering URIs is treated the same way. One exception applies: while a review is in progress, every redirect URI change requires the homepage to be on a proven domain.